**Tags (beta) in Claude Desktop on 3P**

Tags is a beta part of the OpenTelemetry export in Claude Desktop on third-party (3P), the feature that sends session activity to an organization's own collector. Its purpose is to show what work costs, broken down by tag. The organization defines the tag itself. Like the export as a whole, Tags is independent of the telemetry that the app sends to Anthropic.